**Q: My app signs people up for Zoom webinars, looks them up, and sometimes cancels them. I'm new to granular OAuth scopes. Which ones go with those calls?**

The granular-scopes reference in the Zoom plugin (in Anthropic's knowledge-work-plugins repository) gives each registrant operation its own scope, or permission string:

- Add a webinar registrant: `webinar:write:registrant`
- Get a webinar registrant: `webinar:read:registrant`
- List webinar registrants: `webinar:read:list_registrants`
- Delete a webinar registrant: `webinar:delete:registrant`

Fetching one registrant and listing registrants use different read scopes, with the list endpoint using the plural `list_registrants`. All four scopes also come in `:admin` and `:master` forms, for example `webinar:delete:registrant:admin` and `webinar:delete:registrant:master`.